A dog groomer in Ohio already has a Claude plan and wants help with her business finances. She is unsure whether she needs a different plan, where to find the tool, and whether she must already be a QuickBooks customer.

Intuit QuickBooks in Claude became available on December 8, 2026, in the U.S. on all Claude plans, so her current Claude plan qualifies. One condition applies: some features depend on the user's QuickBooks plan. Getting started takes two steps. She installs the plugin from the Claude Marketplace, and then she either connects an existing QuickBooks account or creates a new one, which means she does not need an account beforehand. Anthropic points to a setup guide that walks through the process, and suggests trying a question such as "Which customers owe me money?"